Figures for one household that differ by orders of magnitude between two systems are handled by naming the conflict and keeping the outlier's numbers out of all tables and totals, a rule called the Magnitude-Conflict Convention. Any disagreement on a material fact, meanwhile, has to go to the advisor as a blocking question ahead of finalizing the brief; showing both versions side by side is not the instructed path. Both rules are applied by the `pre-meeting` skill, which builds client review prep in Anthropic's Claude for Financial Advisors plugin.